Hana builds a study helper for a language school. It holds long back-and-forth conversations with learners, and she suspects its replies drift off course after several turns. She wants a way to test the bot and then make it better.

The skill that matches her request is deepeval, part of the DeepEval plugin in the Claude marketplace. It provides the DeepEval evaluation workflow for AI agents and LLM applications. Its description says to trigger it "when the user wants to evaluate or improve an AI agent, tool-using workflow, multi-turn chatbot, RAG pipeline, or LLM app." A multi-turn chatbot is on that list, and Hana wants both to evaluate and to improve hers.

Once she has added the plugin to Claude, a request to evaluate her multi-turn chatbot is the kind that deepeval is meant to trigger on.